**My game-master bot appends a `developer` note right before the player's last turn. Does Claude see it at that spot when I use the OpenAI SDK?**

No, the position is lost. The Claude API's OpenAI SDK compatibility layer hoists every `system` and `developer` message, wherever it sits in the conversation. It concatenates them with a single newline (`\n`) between each and supplies the result as Claude's top-level `system` field, ahead of every message.

Your late note therefore ends up joined to the opening system prompt instead of appearing just before the player's final turn. To add system instructions partway through a conversation, use mid-conversation system messages in the native Claude API.